**Shift+Up/Down in Claude Code**

Shift+Up/Down sets the effort level in Claude Code. The shortcut was added in version 2.1.354, released December 21, 2026. In Apple Terminal the keys differ: press Ctrl+X, then = or -. On clouds, it works for the newest models only. It is not available on the Claude apps gateway, or on the Claude API with telemetry off.